Dividing the character count by four is how a fan-fiction editing tool currently guesses the size of each chapter before asking Claude for feedback. The developer doesn't trust that guess. Long chapters sometimes cost more than expected, and the tool has bumped into rate limits on busy evenings.

The Claude API has an endpoint that replaces the arithmetic. The Token Counting API counts the tokens in a message before that message is sent to Claude:

```
POST /v1/messages/count_tokens
```

Knowing the count in advance helps manage both costs and rate limits. The editing tool can count a chapter first, then decide in its own code whether to send it now, hold it or split it. Once it decides to go ahead, it sends the message through the Messages API at `POST /v1/messages`.